The accessibility-review skill in Anthropic's Design plugin (knowledge-work-plugins repository) offers two tips on ordering the work of a WCAG 2.1 AA audit. It advises starting with contrast and keyboard checks, because it says these catch the most common and impactful issues. It also advises prioritizing by impact, in the words "Fix issues that block users first, polish later."